**For Claude on Google Cloud (Anthropic managed), I figured I'd update a user profile with the same api.anthropic.com URL and API key. Right?**

The Google Cloud request differs in both URL and credential. It's a POST to `claude.googleapis.com` with your project in the path, and the bearer token comes from `gcloud auth application-default print-access-token`:

```bash
curl https://claude.googleapis.com/v1/projects/$ANTHROPIC_GOOGLE_CLOUD_PROJECT/locations/global/claudeOrganization/invoke/v1/user_profiles/$USER_PROFILE_ID \
    -H 'Content-Type: application/json' \
    -H 'anthropic-version: 2026-10-21' \
    -H "Authorization: Bearer $(gcloud auth application-default print-access-token)" \
    -d '{"external_user_details": {"account_status": "suspended"}}'
```

The URL ends with the usual Update User Profile path, `/v1/user_profiles/$USER_PROFILE_ID`, where the ID has the form `uprof_...`. This body marks the account as suspended and leaves unsent fields unchanged.